**What the Workato case study says about stalled AI projects**

Anthropic's case study of Workato, a software company that connects AI agents to enterprise applications, says that enterprise AI projects often stall before they deliver value. It names three obstacles between proof-of-concept and production. Multiple application-specific integrations overwhelm context windows. Open source connectors don't meet security requirements. And there is no clear way to give users access to corporate data without exposing credentials or creating compliance risks.